**Why two profiles appear for the same customer**

Sending the same create request twice leaves you with two separate records on Claude Platform, although both carry an identical customer ID such as `cust_2abc3def`. The fix is to send the request a single time, save the resulting ID alongside your customer's record, and reuse it later. This behavior applies to user profiles, the customer records used by the Linked billing beta, where a matching `reference_id` still produces a new profile.